**Giving a Claude Code session file access to another directory**

When Claude Code needs to reach files in one more folder, you add that folder as a working directory with `/add-dir <path>`. You don't have to enter the whole path by hand, because a partial path brings up matching directories that you accept with `Tab`. Expect file access rather than configuration: Claude Code doesn't discover most of the `.claude/` configuration that the new directory contains. Most network locations are refused, and `\\server\share` is an example of that kind of path.